**`enable_file_checkpointing` on a resumed session**

`enable_file_checkpointing` (Python) and `enableFileCheckpointing` (TypeScript) turn on file checkpointing, the Claude Agent SDK feature for restoring files to an earlier state. A resumed session that performs a rewind must set the option in its own options, even when the original session had it on. If the resumed session omits it, the rewind fails with "File rewinding is not enabled". The Python options for the resumed session look like this:

```python
ClaudeAgentOptions(enable_file_checkpointing=True, resume=session_id)
```